`aws:SourceIdentity` is the condition key that divides the Amazon S3 permissions of the transcripts role, `anthropic-efs-${RoleDigest}-transcripts` (the CloudFormation template fills in `${RoleDigest}`), in a customer-held bucket for Enterprise Frontier Safeguards (EFS) on Claude Platform. A source identity names the job of an Anthropic session, and each of three values gets its own grants:

- `anthropic-efs-transcripts` writes under `transcripts/*`.
- `anthropic-efs-transcripts-removal` lists versions there and permanently deletes them.
- `anthropic-efs-transcripts-check` writes, lists and removes its probe, only under `transcripts/test-setup/*`.